**I'm mapping routes for an internal admin proxy. Which verbs does the single-group URL accept in the Claude Enterprise Admin API? I guessed `PATCH` for edits.**

Edits use `POST`. The path `/v1/organizations/rbac_groups/{rbac_group_id}` takes three methods:

| Method | Action | Scope |
| --- | --- | --- |
| `GET` | Returns the group | `read:rbac_groups` |
| `POST` | Renames the group | `write:rbac_groups` |
| `DELETE` | Deletes the group | `write:rbac_groups` |

Whether all three work depends on the group's `source_type`. A `direct` group, created in claude.ai organization settings or through the API, supports every one. A `scim` group comes from your identity provider and can only be read, so your proxy should expect a 400 when it forwards a rename or a delete for one. All of these calls authenticate with an Enterprise Admin API key.